**Verifier pattern #40 in the math-olympiad skill**

Pattern #40 is a check used by the verifier agents of the math-olympiad skill, which belongs to the math-olympiad plugin in anthropics/claude-plugins-official. It targets any proof step that amounts to a "one-line lemma". The verifier extracts the general form of that lemma and looks for a 2×2 counterexample. If the general form turns out to be false, the verifier must then find what special structure saves this particular instance.